With launch set for Friday, Wei is tempted to let the first dog-walking clients into his app now and look at security once there is revenue. Friends who bootstrapped companies years ago tell him they did the same.

Anthropic's Founder's Playbook for AI-native startups acknowledges that history. Bootstrapped startups in every era often delayed security until late in the build, sometimes until the verge of production launch, so the habit is not new to AI-native projects.

The playbook still draws a firm line. It calls a security review before any user touches the app or solution "the minimum responsible threshold" for releasing a minimum viable product (MVP). Its reasoning is that shipping a live MVP to real users means real data, real exposure and real consequences if something goes wrong. By that standard, Wei's review has to come before the first client logs in.